**`mcp_servers` plus a `tool_addition` system message (beta)**

`mcp_servers` is the Claude Messages API request field that lists connection details for MCP connector servers. Paired with an appended system message whose `tool_addition` block defines an `mcp_toolset`, it makes a server's tools available partway through a conversation while the `tools` array stays as it was. This beta needs `inline-tools-2026-09-15` and one `mcp-client` header (`mcp-client-2026-09-15` or `mcp-client-2026-11-21`). The MCP connector's data retention terms still govern these requests.

```json
{
  "role": "system",
  "content": [
    {
      "type": "tool_addition",
      "tool": {
        "type": "tool_definition",
        "definition": { "type": "mcp_toolset", "mcp_server_name": "calendar" }
      }
    }
  ]
}
```